**Q: I want to get rid of an old scheduled task in Claude Code Desktop, but I'm nervous. Deleting it wipes all the sessions it produced, right?**

No, the sessions survive. Each time a local scheduled task comes due, Claude Code Desktop starts a fresh session for that run. When you choose **Delete** on the task's detail page, the task itself is removed, while the sessions it created are archived instead of being deleted. To get to **Delete**, open the **Code** tab, click **Scheduled** in the sidebar (or **Routines** if your app shows the earlier name), and click the task in the list.